The Smart Embed iframe is the front layer of the Zoom Phone architecture described in the phone skill of the partner-built Zoom plugin, a Claude plugin kept in Anthropic's knowledge-work-plugins GitHub repository. It is served from applications.zoom.us and sits between two other components. Above it, the user or agent UI communicates with the iframe through postMessage events. Below it, the iframe hands an event stream and call controls to a CRM web app, which serves as the event bridge and holds the UI state.